# How to Set Up a Development Copy of Claude Code Action

Claude Code Action is a general-purpose Claude Code action for GitHub pull requests and issues that can answer questions and implement code changes. Its code lives in the anthropics/claude-code-action repository, and that repository's CONTRIBUTING.md describes the setup below.

**Gather the prerequisites.** You need four things: the Bun runtime, Docker (for running GitHub Actions locally), act, and an Anthropic API key for testing. The project's test script installs act automatically.

**Fork and clone.** Create a fork on GitHub, then clone your fork:

```bash
git clone https://github.com/your-username/claude-code-action.git
cd claude-code-action
```

**Install dependencies and set the key.**

```bash
bun install
export ANTHROPIC_API_KEY="your-api-key-here"
```

**Learn the four scripts.** The repository provides these development commands:

- `bun test` runs all tests.
- `bun run typecheck` type checks the code.
- `bun run format` formats the code with Prettier.
- `bun run format:check` checks the code's formatting.

The last two are easy to confuse. One applies Prettier's formatting, and the other is the check of whether the code is formatted.

**Confirm Docker before using act.** Docker has to be running before you call `act`. The contributing guide lists this under common issues and gives one command for checking it:

```bash
docker ps
```